Enterprise Frontier Safeguards (EFS) on Amazon Bedrock must not be used for traffic that includes protected health information (PHI). A Business Associate Agreement (BAA) with the cloud provider does not lift this restriction. A BAA with Anthropic has a separate consequence: if the company has one, EFS is not currently available for its organization on Amazon Bedrock.